Saving the upgraded agent behind a warehouse robot scheduling dashboard fails with a 400. The developer changed one line, moving the agent's model to Claude Fable 5.2, and left `claude-opus-5-6` as the model that it asks for guidance.

That second model is the advisor in Claude Managed Agents (beta), a model that the session's primary thread consults mid-turn. An agent on Claude Fable 5.2 or Claude Mythos 5.2 accepts only `claude-fable-5-2` or `claude-mythos-5-2` as its advisor, and the pairing is validated when the agent is saved. The advisor's `model` has to change along with the agent's model. In the Python SDK:

```python
agent = client.beta.agents.create(
    name="Robot scheduler",
    model="claude-fable-5-2",
    system="You schedule robot tasks for each shift.",
    multiagent={
        "type": "multiagent_20261001",
        "advisor": {"type": "enabled", "model": "claude-fable-5-2"},
        "subagents": {"type": "disabled"},
        "workflows": {"type": "disabled"},
    },
)
```

Agents on these two models pair only with redacted advisors, so the client sees `[{"type": "redacted"}]` in place of the advice.